**RSA 2048, ECDSA P-256 and SHA-256 as floors for MCP tunnel certificates**

RSA 2048-bit and ECDSA P-256 are the smallest keys allowed in certificates for MCP tunnels on Claude Platform (research preview), and SHA-256 is the weakest allowed signature. Larger keys and stronger signatures are fine. The same floors hold for the CA (certificate authority) certificate registered on the tunnel and for the server certificate presented by the proxy, and each must be within its validity period. These checks concern certificates issued through your own PKI.